The config file for a landscaping company's crew-messaging agent has a single setting called `slackUrl`, and the developer is about to use it in two places. Those two places need different addresses.

An MCP OAuth credential in a Claude Managed Agents vault, the store for MCP server logins, involves two URLs, set on two builders in the Anthropic Java SDK's beta API:

- `mcpServerUrl`, on `BetaManagedAgentsMcpOAuthCreateParams`, is the MCP server the credential is for: `https://mcp.slack.com/mcp`.
- `tokenEndpoint`, on `BetaManagedAgentsMcpOAuthRefreshParams`, is the OAuth token endpoint: `https://slack.com/api/oauth.v2.access`.

```java
BetaManagedAgentsMcpOAuthCreateParams.builder()
    .mcpServerUrl("https://mcp.slack.com/mcp")
    .accessToken("xoxp-...")
    .expiresAt(OffsetDateTime.parse("2026-04-15T00:00:00Z"))
    .refresh(BetaManagedAgentsMcpOAuthRefreshParams.builder()
        .tokenEndpoint("https://slack.com/api/oauth.v2.access")
        .clientId("1234567890.0987654321")
        .scope("channels:read chat:write")
        .refreshToken("xoxe-1-...")
        .clientSecretPostTokenEndpointAuth("abc123...")
        .build())
    .build();
```

The config should hold two settings, one for the server on the outer builder and one for the token endpoint inside `.refresh(...)`.